**Q: My understanding is that S&P Global's tear-sheet skill gathers all the data for an IB/M&A profile first and saves it at the end. Is that right?**

No. The IB/M&A reference of the tear-sheet skill, part of S&P Global's plugin in anthropics/financial-services, tells Claude to write results to disk immediately after each query. The files go in `/tmp/tear-sheet/`:

- `company-profile.txt` for the profile query
- `financials.csv` for raw financials
- `segments.csv` for segment data, skipped if no segment data is returned
- `valuation.csv` for the company's own multiples
- `peer-comps.csv` for peer data
- `ma-activity.csv` for the company's deals
- `relationships.txt` for relationships and ownership

Comparable transactions get no file of their own; Claude appends them to `ma-activity.csv`.